An 80,000-token prompt and a 150,000-token prompt land on opposite sides of a price threshold on Claude Haiku 5.5, which sits at 100,000 tokens. Per million tokens, the shorter prompt has input at $0.10 and output at $0.50, while the longer one has input at $0.50 and output at $2.50. Prompt cache rates shift too: reads (hits and refreshes) go from $0.01 to $0.05, 5-minute cache writes from $0.125 to $0.625, and 1-hour cache writes from $0.20 to $1.